A law student's own view of a case is what the professor should see in the assessment part of an internal status summary, so an AI-assisted draft may supply scaffolding for it but cannot write it. This limit is stated by the `status` skill in the legal-clinic plugin of Anthropic's claude-for-legal GitHub repository. It applies to summaries generated with `/legal-clinic:status internal`, under their "Student's assessment" heading.